Signing in first, on the machine where the work will run, is how an OAuth 2.0 remote server for the Model Context Protocol (MCP) gets prepared for certain Claude Code runs. You complete the login through `/mcp` in an interactive session or through `claude mcp login <name>` in a shell, and only afterward launch the run. This sequence applies to runs started with `claude -p` and to runs through the Agent SDK.